`SDKControlInterruptResponse`, the receipt that `interrupt()` resolves with in the TypeScript Agent SDK on Claude Code v2.1.205 or later, is a snapshot taken at the moment the interrupt is processed. On a clean interrupt it arrives before the interrupted turn's `SDKResultMessage`. Read the receipt rather than inspecting the queue after that result. The loop starts the next queued turn immediately, so by then the queue has already changed.